During a planning call, a product manager asked Claude aloud for something that needed one of her connected tools, and it didn't go the way it had the month before. She suspects an administrator changed something, but there are two candidates.

The Claude Compliance API tells them apart. `GET /v1/compliance/activities` returns `ClaudeOrganizationSettingsUpdated` activities whose `updates` array lists each changed setting by `type`:

- `claude_meetings_member_connectors_enabled` covers the setting that lets Claude use a member's connectors when that member asks during a meeting.
- `claude_meetings_voice_requests_enabled` covers the setting that lets members ask Claude out loud, in meetings, for what needs their connectors.

Each entry has an optional `previous_value` and `current_value`, a boolean or null. Someone with Compliance API access can check both types and see which Claude Meetings setting moved, and in which direction.